Sofia's teammate recorded a customer's eligibility statement with Anthropic last week. When Sofia looks at the customer's record, that part is an empty object, and she suspects the write failed.

The field is `policy_attestations` on the Claude API's beta `BetaUserProfile`, the record of an end customer. Reading it requires the `platform-efs-attestation-2026-11-05` beta header. Without that header it can be `{}` whatever the profile holds, so Sofia should repeat the request with:

```bash
-H 'anthropic-beta: platform-efs-attestation-2026-11-05'
```

The map is keyed by attestation key, for example `efs_edc_20261119`. Each value says how the platform established the attestation. Type `list` comes with an `eligibility_list_id` and means the customer was found in an eligibility list version. Type `policy` means the platform applied the policy's definition itself. Type `unspecified` means it was recorded without saying how. Only platforms approved by Anthropic can send attestations.